A misspelled key, or a correctly spelled key written at the wrong level, is what to look for when Claude Approvals won't read a key in a policy file. Claude Approvals is a check that tells a GitHub pull request whose approval is still needed, and its policy file has a set of top-level keys and a set of rule keys to compare against. The refusal that calls for this spelling and level comparison begins with "no key of this name is read at this place".